**The Grant access dialog for a CMEK key**

**Grant access** in the Google Cloud console gives Anthropic its roles on a Cloud KMS key used for Claude's customer-managed encryption keys (CMEK). Reach it from the key ring details page: select the checkbox beside the key, then open the **Permissions** panel. **Resource** must show the key, not the key ring or project. Fill in **New principals** with `anthropic-cmek-client-us@gcp-anthropic-cmek-clients.iam.gserviceaccount.com`, never with an address from email or chat. Set **Role** to Cloud KMS CryptoKey Encrypter/Decrypter, click **Add another role** to include Cloud KMS Viewer, and finish with **Save**.